**Reading the message on a greyed-out or hidden Claude feature**

The wording on an unavailable feature tells a Claude Enterprise member where the restriction lies. "Contact your admin to request access to this feature." points to the member's custom roles, none of which grant it. "This feature is disabled for your organization." points to the organization-level toggle, which no custom role can override. Either way the feature shows as greyed out or is hidden, the display for restricted capability access.